A medical writer asks for paper summaries in one go and finds the quality uneven from one paper to the next. Inconsistent results from a single prompt are one of the cases where Anthropic's "Best practices for prompt engineering for 2026" recommends prompt chaining, meaning separate sequential prompts where each output feeds the next. The other cases are a complex request that needs breaking into steps, iterative refinement, multi-stage analysis, and work where intermediate validation adds value.

The article's three-step example fits her job:

1. "Summarize this medical paper covering methodology, findings, and clinical implications."
2. "Review the summary above for accuracy, clarity, and completeness. Provide graded feedback."
3. "Improve the summary based on this feedback: [feedback from step 2]"

According to the article, each stage adds refinement through focused instruction.